**`/rewind` after a background forked skill in Claude Code**

`/rewind` has limited reach after a forked skill (one with `context: fork`) has run in the background in Claude Code. Such a skill applies its edits outside the session's checkpoints. `/rewind` then restores only the files Claude had already edited in the conversation. The skill's edits to other files stay in place, so use git to revert them.